When a query carries several non-SDK signals, rank decides the winner in the Zoom plugin's example `zoom-general` router from the knowledge-work-plugins repository. With no meeting or video SDK signal present, the order is `virtual-agent`, `contact-center`, `zoom-apps-sdk`, `zoom-rtms`, `zoom-team-chat`, `phone`, `zoom-cobrowse-sdk`, `zoom-ui-toolkit`, `probe-sdk`, `zoom-websockets`, `zoom-webhooks`, `zoom-mcp/whiteboard`, `zoom-mcp`, `zoom-rest-api` and `zoom-oauth`. A query that mentions both a webhook and OAuth, and nothing ranked higher, therefore gets `zoom-webhooks` as primary. If no check matches, the fallback is `zoom-general`. This ranking is written into `pickPrimarySkill`.